**Decision guide: getting fast responses when moving to Claude Sonnet 5.6**

Thinking can't be disabled on Claude Sonnet 5.6, and it adds time. If your Messages API application ran without thinking and depends on speed, these questions help you choose a path.

**What kind of workload is it?** Coding, agents, documents, and classifiers are recommended to move to Claude Sonnet 5.6. Chat and support deserve a test beforehand, because a reply can begin later. At `low` effort, add roughly 16,000 to `max_tokens` for coding, agents, and documents, and roughly 1,024 for classifiers, chat, and support.

**Is `low` effort fast enough?** Try it first, with `output_config={"effort": "low"}` in Python. Effort is the sole request parameter that adjusts how much Claude Sonnet 5.6 thinks. The `low` level reduces thinking and lets the model skip it on simpler requests. The cost is that the model checks its work less.

**Still too slow?** Prompt the model to think less. Quality can drop as a result, most of all on tasks that depend on reasoning.

**Did both options fall short?** Only at this point should you pick Claude Sonnet 5.5, which can run with thinking off. If you are already on it, stay there. If you come from Claude Sonnet 5, 4.6, 4.5, or 4, or from Claude Haiku 5.5 or 4.5, its off setting is `"between_tools"` instead of `"disabled"`:

```python
client = anthropic.Anthropic()

client.messages.create(
    model="claude-sonnet-5-5",
    max_tokens=4096,
    thinking={"type": "between_tools"},
    output_config={"effort": "high"},
    messages=[{"role": "user", "content": "..."}],
)
```

That `thinking` value returns a 400 error if sent to Claude Sonnet 5.6.